As soon as a connector returns a listed personal field, for instance a Social Security number or an employee's home address, any skill in Anthropic's small-business plugin has to apply the plugin's personal-data rules. Seven skills are named as the ones governed first, namely `payroll-prep`, `plan-payroll`, `hiring-screener`, `tax-season-organizer`, `ap-processor`, `ticket-deflector` and `month-end-prep`. This scope is defined under the heading "Skills this governs first" in the shared file `small-business/shared/personal-data.md`.